A log-analysis agent reasons at length before its first search, then acts on the search results with no reasoning at all. Its developer wants Claude to reconsider once the data comes back.

In the Claude API, the thinking type determines where thinking appears in a tool loop. The agent uses extended thinking, which is deprecated. That type always thinks ahead of the first call, but it thinks after a tool result only with a beta.

Adaptive thinking fits the goal better. It appears before the first tool call when the request calls for it, and after a tool result when that result calls for it. The after-result behavior holds on every model that has adaptive thinking. Since both points are conditional, the agent's code should accept responses without a `thinking` block, including the first one.